**Q: I assumed most companies using Claude through Microsoft Foundry were still running small experiments. Is that how Anthropic sees it?**

Anthropic describes it differently. In its description of the November 12, 2026 webinar "Claude in Microsoft Foundry: control the cost, prove the value," Anthropic says that Claude adoption in Microsoft Foundry is moving from pilots to production across entire organizations. It adds that leaders want three answers: who is using Claude, what it costs, and how it is paying off. The webinar was billed as a technical session that answers all three of those questions.